Two siblings browse the Claude marketplace together. Leila owns a bicycle repair shop, her brother Omar is an accountant with many clients, and they see two Intuit listings that both involve QuickBooks. Which one should each pick? The difference lies in the intended user. The Intuit Accountant Suite connector is built for accountants, so it is Omar's choice. Its listing says that it will include new features built explicitly for accountants, which will be rolled out across the beta, so Omar should treat those features as still to come. Leila's case gets a direct answer in the same listing: "Running a small business? Use the Intuit QuickBooks connector instead." As an owner keeping her own shop's books, she should add the Intuit QuickBooks connector.